**I assumed `session.thread_created` in Managed Agents always means a subagent was spawned. Are there other causes, and how would I tell them apart?**

There are three causes in total. Claude Managed Agents emits `session.thread_created` when a subagent thread is spawned in a multiagent session, when an advisor consultation starts, and when a workflow run creates a thread.

Two clues separate them. An advisor consultation has the thread name `anthropic.advisor`. A thread created by a workflow run has `workflow_run_id` set to that run's id, whereas on any other thread, subagent and advisor threads alike, `workflow_run_id` is `null`. So a non-null `workflow_run_id` identifies a workflow thread, the advisor name identifies a consultation, and the remaining case is a spawned subagent.